**What is the HIPAA status of Claude's computer use tool?**

*I'm compiling a feature matrix of Claude Platform tools. What goes in the HIPAA column for computer use, and which endpoint does it cover?*

Put "Eligible." The computer use tool, which gives Claude screenshot, mouse, and keyboard control of a desktop environment, is eligible for HIPAA readiness. The applicable endpoint is the Messages API: `/v1/messages` requests that use the `computer` toolset or tool.

If your matrix has a zero data retention column, computer use is eligible there too, with restrictions that apply to Covered Models. The endpoint scope is the same for both columns, so `/v1/messages` with the `computer` toolset or tool covers the HIPAA entry and the zero data retention entry.